**`InternalServerError` in the Claude SDK is only for status 500, isn't it? I've got 529s landing in that block.**

It's wider than its name suggests. In the Claude Python and TypeScript SDKs, `InternalServerError` catches every 5xx, which includes 500, 504, and 529. To treat those last two separately, catch their own classes first: `OverloadedError` for 529 and `GatewayTimeoutError` for 504. Here `send_request()` stands for your own API call:

```python
try:
    send_request()
except anthropic.OverloadedError:
    print("529")
except anthropic.GatewayTimeoutError:
    print("504")
except anthropic.InternalServerError:
    print("any other 5xx")
```

The C# SDK has the same structure under different names: `AnthropicOverloadedException` for 529, `AnthropicGatewayTimeoutException` for 504, and `Anthropic5xxException` for the entire 5xx range.